The style notes in the Anthropic C# SDK's CLAUDE.md open with "Type safety comes first." Null-forgiving `!`, casting around the compiler, `object` or reflection, and manipulating raw JSON where typed models exist are described as occasionally necessary but usually a sign that something should be restructured, for example by pattern-matching once and passing the validated value on. The notes also cover immutability: a mutable collection exposed through a read-only interface can be cast back, so it should be wrapped in `ReadOnlyDictionary`, as `SseAggregator` does, or replaced with the frozen collections that the models use.